**Worked example: three customers, five user profiles**

Fieldnote, a fictional analytics product, is adding Linked billing (in beta on the Claude API) so that customers pay for Claude usage from their own Claude organizations. Each customer approves Fieldnote's OAuth app one time, and the approval connects the customer's organization to a user profile: a record inside Fieldnote's own organization that represents that customer.

Fieldnote settles the mapping before linking anyone. The customer picks the organization on approval, so the account team first asks each customer how its teams use Claude organizations.

| Customer | Answer | Profiles |
| --- | --- | --- |
| Arden Foods | Four teams share one organization | 1 |
| Brill Media | Three teams, each with its own organization | 3 |
| Corvo Labs | One team, one organization | 1 |

The counts follow from a rule that holds within a single app: an organization links to at most one of the developer's profiles, and a profile links to at most one organization.

Suppose Fieldnote had given Arden's four teams a profile each. The first team's approval would link the shared organization. When the second team selected that same organization for its own profile, the approval would be refused with `user_profile_already_linked`. Brill shows the other half of the rule: one profile cannot cover three organizations.

Corvo already has a profile from earlier usage. It isn't archived, so Fieldnote links it as it stands, and both the ID and the usage history survive unchanged. An archived profile could not be linked.